**How do I turn off `/loop` and in-session scheduling in Claude Code completely?**

Set this environment variable:

```text
CLAUDE_CODE_DISABLE_CRON=1
```

It disables the scheduler for session-scoped scheduled tasks entirely. `/loop` and the `CronCreate` tool, which schedules new tasks, become unavailable. Tasks that were already scheduled stop firing too.

One thing can remain. As long as the project's `.claude/scheduled_tasks.json` file holds tasks, the `CronList` and `CronDelete` tools stay available. That lets you keep asking Claude to list those tasks or cancel them while scheduling is switched off.